**Choosing a verdict when a Claude Approvals classifier doesn't answer**

To control what a Claude Approvals rule decides after a classifier run yields nothing, first check where the rule reads the classifier. A comparison in the rule's own `if` has to be moved into an override, because no override can pick a different verdict for an answer missing there. Next, add an override that tests for the no-answer value, `= incomplete` or `= error`, and order it above the overrides that read the answer:

```yaml
"repo/change_risk = incomplete"
```

This applies to the `.claude/approvals.yml` policy file in Claude Approvals (public beta, Team and Enterprise).